**From an idea to a running program: Boris Cherny's London keynote**

The keynote at Code w/ Claude London 2026 began with a personal story. Boris Cherny, Head of Claude Code, described the first time he felt the "magic" of coding. As a secondary school student he wrote TI-83 programs that solved his math homework and tests. He also taught himself HTML so that his eBay listings for Pokémon cards would sell better. He learned by tinkering, and getting something to run was exciting.

Cherny then suggested that programming had become complicated somewhere along the way. Compilers, typecheckers and build systems each added a layer, and every layer pushed the distance between "I have an idea" and "it runs" a little further out. Anthropic's recap, dated May 26, 2026, argued that agents are collapsing this distance again, since a person describes a problem and the program shows up. It compared this to the calculator feeling, "except the calculator can write a distributed system."

The same theme ran through the rest of the event, which brought Code w/ Claude to Europe for two days of keynotes, breakout sessions and workshops. Builders, developers and founders joined the teams building Claude for workshops on topics such as moving past the basics of Claude Code and optimizing thinking budgets and effort levels across Anthropic's models. Anthropic said it showed how the company itself and customers like Spotify, Base44 and Legora were already recapturing that experience.